**Q: Our accounting team can't run scripts and has no database credentials. My understanding is that the Tres Finance ERP rule skill for Claude Code doesn't need either. Is that right?**

A: That's right. The tres-erp-rule-suggestions skill, part of the TRES Finance plugin for Claude Code, states that "No scripts or database access required." Data fetching, validation, and rule application all go through the tres-finance MCP server. Wallets, the chart of accounts, existing rules and transaction counts are read with GraphQL queries sent over that connection. What the team does need is a working MCP connection to the right organization: the skill's first step checks it and tells Claude to ask the user to reconnect if the server is not connected or the org doesn't match.